Hana schedules a large overnight migration check that coordinates about eighty agents from a script. Nobody will be at a keyboard to approve the run, and her project pins an old release of the TypeScript Claude Agent SDK.

The feature she is using is dynamic workflows, which orchestrate many subagents from a script that the runtime executes outside the conversation context. It runs through the `Workflow` tool, and that tool is available in the TypeScript Agent SDK v0.3.149 and later, so Hana first raises her pinned version to at least that release. Then she lists `Workflow` in `allowedTools`, which auto-approves workflow runs:

```typescript
import { query } from "@anthropic-ai/claude-agent-sdk";

for await (const message of query({
  prompt: "Check every service in this repo for migration problems",
  options: {
    allowedTools: ["Read", "Grep", "Glob", "Workflow"]
  }
})) {
  if ("result" in message) console.log(message.result);
}
```